`low`, `medium`, `high`, `xhigh` and `max` are the values of `effort` in the Claude Messages API, listed from the least thinking to the most. The parameter steers depth for adaptive thinking (`thinking: {"type": "adaptive"}`), the mode where Claude determines when and how much to think. It is nested in the request's `output_config` field. Support for `xhigh` and `max` depends on the model, so check the chosen model before sending either one.

```json
{
  "model": "claude-opus-5-6",
  "max_tokens": 16000,
  "thinking": {"type": "adaptive"},
  "output_config": {"effort": "medium"},
  "messages": [{"role": "user", "content": "Outline a caching strategy."}]
}
```